Get Plugin Version, a Claude API endpoint in the Plugins API for Claude Enterprise organizations, can be called with curl:

```bash
curl https://api.anthropic.com/v1/organizations/plugins/$PLUGIN_ID/versions/$VERSION \
    -H 'anthropic-version: 2026-10-21' \
    -H "Authorization: Bearer $ANTHROPIC_API_KEY"
```

`$PLUGIN_ID` is the Plugin's ID (prefixed `plugin_`), and `$VERSION` is a Plugin Version ID (prefixed `pluginver_`) or `latest`. The key travels as a bearer token in the `Authorization` header, next to the header `anthropic-version: 2026-10-21`.